**Q: Once I'm happy with the rebalance plan, the skill queues up the orders at the custodian for my final click, doesn't it?**

It doesn't. The portfolio-rebalance-review skill in Anthropic's Claude for Financial Advisors plugin only drafts a rebalance plan. Its execution note says that it "never stages, places or executes an order," so queuing or staging trades is excluded just as firmly as placing them. The plan, with its Buy and Sell rows, is a draft for the advisor to weigh. If the advisor decides to trade, any orders go through the advisor's own custodian workflow, outside the skill.